While writing a runbook, a site reliability engineer at an online furniture retailer reaches a blank entry. Her company encrypts its stored Claude Platform data with its own key, and she needs to record where that key gets replaced, where it gets switched off, and where a record of its use could be found.

For customer-managed encryption keys (CMEK) on the Claude Platform, all three answers point to the company's own key management service (KMS), which is either AWS KMS or Google Cloud KMS. The customer owns the key there, so the customer rotates it and revokes it in that KMS. The KMS can also log key operations. Before she describes the effects of revocation in the runbook, she should read Anthropic's CMEK docs, which explain what revoking a key covers.